Before the monthly operations review, a platform lead at an online retailer needs three answers: are the database backups in order, what is the service costing, and how are the team's ClickPipes set up? The company runs on ClickHouse Cloud. The ClickHouse plugin for Claude Code covers all three questions. Once it connects Claude to the company's ClickHouse Cloud databases, it lets a user monitor service backups, review billing costs and inspect ClickPipe configurations. Each of these tasks is done through natural conversation. The lead can ask Claude about the backups for a given service, follow with a question about billing costs, and then ask to see how a particular ClickPipe is configured, typing each request in plain language.